**The Batches API does not take server-side refusal fallbacks**

The Batches API rejects any request that includes `fallbacks`. That beta parameter of the Claude API names a model to re-run a request on after a policy decline, for example `fallbacks=[{"model": "claude-opus-4-8"}]` on a `claude-fable-5-2` call. Although including it by default is recommended for `claude-fable-5-2` code, the recommendation cannot carry over to batch requests, where this route to a fallback model is closed.